The Google Sheets plugin in the Claude marketplace, which lets Claude read, analyze, and update spreadsheets, names four uses in its listing. According to the listing, it is useful for analyzing survey results, keeping trackers and planning sheets up to date, pulling numbers into reports, and asking questions about data in plain language.